Setting a region or project ID for a single user of the Claude Office add-in normally takes one command. Secrets need more thought, since a `gateway_token` or `google_client_secret` typed into the command ends up in both shell history and the conversation transcript, and loading values from a bulk CSV file is the alternative. The single-user write is a Microsoft Graph PATCH sent with `az rest`, with the user's UPN, the attribute key and the value substituted in:

```bash
az rest --method PATCH \
  --uri "https://graph.microsoft.com/v1.0/users/<upn>" \
  --body '{"extension_c2995f3111e74882b7a7ef9def0a0266_<key>":"<value>"}'
```